While browsing the files of a plugin template, an engineering manager notices odd strings with two tildes in front, such as `~~Jira`. His team uses Asana, and he isn't sure whether these are typos.

They are deliberate. In the templates handled by cowork-plugin-customizer, a skill in Anthropic's knowledge-work-plugins repository, a `~~` prefix marks a placeholder: a customization point that needs to be replaced with a real value. The skill's own examples are `~~Jira` → `Asana` and `~~your-team-channel` → `#engineering`.

After locating the plugin, the skill has Claude check for placeholders with this command:

```
grep -rn '~~\w' /path/to/plugin --include='*.md' --include='*.json'
```

The search runs recursively through the plugin directory and looks only at Markdown and JSON files. For the manager, a hit like `~~Jira` is a spot where his team's actual tool belongs.